**First steps for getting the Prior Auth Review skill into Claude.ai**

*Where do I start if I want the prior auth skill in Claude.ai? And is it different for me as a single user versus our org owner?*

The first two steps match for both. Whether you're an individual Claude user or an Organization Owner on a Team or Enterprise plan, begin by downloading the ZIP file for prior-auth-review-skill. Next, review the sample skill thoroughly and make edits and adjustments so that it fits your workflow, or the organization's workflows in the owner's case. The upload comes after that, and there the paths split: an owner uploads the zip file in the organization's skills and plugins, while an individual opens skills in Claude and selects Add.